Stream-first is the recommended ordering for talking to a Claude Managed Agents session: open the stream, then send. The reason is that the event stream delivers only events occurring after it opens. In the Python SDK, the `client.beta.sessions.events.send` call therefore goes inside the `with` block of `client.beta.sessions.events.stream`, ahead of the loop that reads events.

```python
with client.beta.sessions.events.stream(session_id=session.id) as stream:
    client.beta.sessions.events.send(
        session_id=session.id,
        events=[{"type": "user.message",
                 "content": [{"type": "text", "text": "Review the auth module"}]}],
    )
    for event in stream:
        ...  # process events
```